**How do I see which workspaces a federation rule has, and attach another?**

*I've got a federation rule set up for our organization and I'm working in the Anthropic Python SDK. I'd love to look at the workspaces tied to it and then add one more. Where do I start?*

Start at the nested resource `client.organization.federation.rules.workspaces`. Its `list` and `add` methods both take the rule's ID as the first argument:

```python
workspaces = client.organization.federation.rules.workspaces
page = workspaces.list(federation_rule_id, **params)
added = workspaces.add(federation_rule_id, **params)
```

The two calls share one path, /v1/organizations/federation_rules/{federation_rule_id}/workspaces. Listing is a GET that returns `SyncPageCursor[FederationRuleWorkspace]`, and adding is a POST that returns a single `FederationRuleWorkspace`.